The ai-inventory skill, part of the ai-governance-legal plugin in Anthropic's claude-for-legal repository, exists to enforce one idea, stated in its own words as "role and tier are per-system, not per-company." Under this rule, an organization's EU AI Act role and risk tier are assessed separately for each AI system. The skill's example is a single organization that is a provider of System A, a deployer of System B and an importer of System C. According to the skill, each such combination triggers a different set of obligations under the AI Act.